**Support thread: "Are we getting the preserved-thinking 400 or not?"**

**Developer:** We run Claude Opus 5.5 on the Claude API, we trim old tool results, and we don't set `prefix_mismatch_behavior`. Our batch jobs all come back 200. Safe?

**Engineer:** A 200 from the Message Batches API tells you nothing, since it returns 200 whether or not the check errors. Preserved thinking compares each replayed `thinking` block with the conversation that produced it, and trimming breaks that match. Look at the responses production already gets. Either some requests show 400s from this check, or, if you send only the `thinking-binding-controls-2026-08-01` beta header, requests that passed carry a `thinking_mismatch_allowed` entry for every block that failed.

**Developer:** Can I test it directly?

**Engineer:** Take a history Claude Opus 5.5 produced, edit a turn that comes before a thinking block, and send it with that beta header and without the field. Send the unedited version too. A 400 only on the edited one means you got the error. `thinking_mismatch_allowed` entries mean you didn't. An empty array proves nothing.

**Developer:** And if I see the entries, we're exempt?

**Engineer:** No. On Claude Opus 5.5, as on Claude Fable 5.1, Claude Sonnet 5.5 and Claude Haiku 5.5, one result makes no promise about later requests. Go append-only, set `prefix_mismatch_behavior` to opt in to enforcement, or write code for both outcomes.

**Developer:** How do I see the enforced path work?

**Engineer:** Run the self-test, a deliberately broken conversation, with a test key. Never point it at production traffic.